Four outcomes are possible for a skill version tracked in Improve mode by Anthropic's skill-creator plugin: "baseline", "won", "lost" and "tie". The outcome sits beside the version's pass rate from grading, `expectation_pass_rate`, in that version's entry of the `iterations` array in `history.json`. The field that holds it is `grading_result`, as in `"grading_result": "baseline"` for v0 in the documented example.